**Timeline: three credentials in one GitHub Actions job that calls the Claude API**

A job that uses Workload Identity Federation (WIF) handles three different tokens in sequence, and each has its own purpose.

**1. The request token.** In a job with the `id-token: write` permission, the runner exposes `ACTIONS_ID_TOKEN_REQUEST_TOKEN` and `ACTIONS_ID_TOKEN_REQUEST_URL`. The first is sent in an `Authorization: Bearer` header when calling the second.

**2. The identity token.** GitHub's response contains a signed JWT under `value`. The job extracts it and stores it in a file:

```bash
curl -sS -H "Authorization: Bearer $ACTIONS_ID_TOKEN_REQUEST_TOKEN" \
  "$ACTIONS_ID_TOKEN_REQUEST_URL&audience=https://api.anthropic.com" \
  | jq -r .value > /tmp/gha-jwt
```

This JWT says who is asking. Along with `iss`, `sub` and `aud`, a push to main carries `repository` (`your-org/your-repo`), `repository_owner` (`your-org`), `ref` (`refs/heads/main`) and `event_name` (`push`), plus `sha`, `workflow` and `actor`. An Anthropic federation rule is matched against such claims to determine whether the run can authenticate.

**3. The access token.** The workflow exchanges the JWT for a short-lived Anthropic access token. Calls to the Claude API use this third credential.

A typical rule for pushes to main has the following fields in addition to its `match` object, which holds the conditions on claims and is left out here:

```json
{
  "name": "gha-main",
  "issuer_id": "fdis_...",
  "target": {
    "type": "service_account",
    "service_account_id": "svac_..."
  },
  "workspace_id": "wrkspc_...",
  "oauth_scope": "workspace:developer",
  "token_lifetime_seconds": 600
}
```

They name the rule, the registered issuer, the target service account and the workspace, and they set the `workspace:developer` scope and a token lifetime of 600 seconds.